Webhook Only, the Zoom app type that receives events without API access, comes with a condition in the App Types reference of the partner-built Zoom plugin for Claude: "Use this when you ONLY need events." In any other case the advice is to add webhooks to a General App or to a Server-to-Server OAuth (S2S) app, either of which can both receive events and call APIs.